Kenji runs workplace services and has four requests for his developer: give certain staff a fixed desk, take those desks back later, see how busy the shared desks are at each site, and fetch the scannable code for a space. The granular-scopes reference in the Zoom plugin, from Anthropic's knowledge-work-plugins repository, lists the Zoom Workspaces OAuth scopes. Setting a desk assignment uses `workspace:write:assignment:admin`, and deleting one uses `workspace:delete:assignment:admin`. Getting a desk assignment uses `workspace:read:assignment` or `workspace:read:assignment:admin`. A location's hot desk usage uses `workspace:read:usage` or `workspace:read:usage:admin`. Getting a workspace QR code uses `workspace:read:qr:admin`. Setting assignments, deleting them and fetching the QR code are listed only in `:admin` form.